**Finding the effort levels a model allows**

Before choosing an effort (reasoning_effort) level such as `max` or `low` on the Claude API, an application can confirm that the target model supports it. The beta `GET /v1/models` response reports five levels individually, `low`, `medium`, `high`, `xhigh` and `max`, along with an overall `supported` flag. Code should allow for `null` in the `xhigh` slot. All of this sits in the model's `capabilities.effort` object.